Security teams that want to use Claude Opus across the whole life of a vulnerability, from deciding what counts as one through discovery, verification, triage and patching, have a set of published best practices from Anthropic. They come with a repo holding two kinds of material: skills meant for interactive workflows and a demo harness meant for autonomous scanning. The practices appeared on May 27, 2026, under the title "Using LLMs to secure source code".